**I assumed the Claude Excel add-in was a beta for Enterprise customers only. Can I use it on my Pro subscription?**

Yes, Pro includes it, and it isn't a beta. Claude for Excel, the add-in that puts Claude inside Microsoft Excel, is generally available on four plans: Pro, Max, Team, and Enterprise. Pro and Max subscribers have access just as Team and Enterprise members do. To start on your own, install it from the "Claude for Microsoft 365" listing on Microsoft AppSource, activate the add-in in Excel, and sign in with your Claude account.